Claude Code, Anthropic's agentic terminal coding tool, should be run inside performance-critical directories such as `api/` or `core/` when the codebase is large, according to the article "Optimize code performance quickly" (October 6, 2025). Doing so avoids analysis of static assets or configuration files that don't impact performance. The article also says Claude Code identifies recurring inefficiencies and suggests architectural improvements that address multiple bottlenecks simultaneously: connection pooling, strategic caching and optimized database query patterns.